A token count read right after canceling a dream in Claude Managed Agents might not be the final one. Work already in flight on the dream, a research-preview memory curation job, winds down over a few seconds, and the numbers can keep changing during that time. To record the final figure, a developer fetches the canceled dream repeatedly until the values in its `usage` fields stop moving.